A senior accountant at a medical device company needs to book unpaid supplier bills and depreciation at month end. Looking through the Finance plugin for Claude, she sees two skills with similar names and wonders how they differ. The journal-entry skill prepares entries with proper debits, credits and supporting detail. It is used for month-end accruals (AP, payroll, prepaid), for recording depreciation or amortization, and for posting revenue recognition. The journal-entry-prep skill prepares entries with proper debits, credits and supporting documentation for month-end close, such as accruals, prepaid amortization, fixed asset depreciation and payroll entries. Their stated uses overlap, and both cover her accruals and depreciation. Entries from either skill should be reviewed by qualified financial professionals before use in reporting or filings.